**If I delete a memory from a Claude API memory store, its history disappears with it, doesn't it?**

It doesn't. Memory versions, the entries that each record one change to a memory, belong to the memory store rather than to the individual memory. They stay after the memory is deleted.

Each version is retained for at least the version retention period, counted from when that version was written. The exception is deleting the memory store itself, in which case this retention guarantee does not apply.

Deleting a memory is therefore not a way to clear what its earlier versions recorded. The operation that changes an existing version is redaction, through the beta endpoint `POST /v1/memory_stores/{memory_store_id}/memory_versions/{memory_version_id}/redact`.